To see where it landed after June 26, 2026, an organization could visit platform.claude.com/settings/limits in the Claude Console, which displayed both its current limits and its tier. For most organizations the tier was higher than before, and none had their limits reduced. The page would show one of the three consolidated Claude API usage tiers: Start, Build or Scale.